A market research tool caps what each customer's session may spend. One customer reports that a follow-up question was rejected, another says a question went through but got no reply, and the event log shows no new tool activity for either.

Both sessions hit the budget. In Claude Managed Agents (beta) with async tools, the agent makes tool calls from scripts, and those scripts can be open when the primary thread stops at the budget. From then on, their new calls fail, and such failures have no event, which explains the quiet log.

Your next message gets a 400 error, as the first customer saw. The second customer's message was accepted by the API just before the cap. A message like that waits at least until you raise or remove the budget, so the tool has to change the budget before a reply can come.